A credit research team uses Claude to interpret financial ratios, and it has just begun covering hospital groups. The packaged analyzer that the team uploaded has manufacturing benchmarks but none for healthcare, so one developer proposes uploading a second copy under another name.

Custom skills (self-made expertise packages for Claude) support versioning, so the existing skill can simply grow. The Claude Cookbook notebook "Building custom Skills for Claude" (October 15, 2025) works through this very case in two steps. First it edits the skill's files, adding healthcare industry benchmarks to the `BENCHMARKS` dictionary in the Financial Analyzer's `interpret_ratios.py`, with entries such as:

```python
'current_ratio': {'excellent': 2.3, 'good': 1.8, 'acceptable': 1.4, 'poor': 1.0},
```

The edit also covers debt-to-equity, ROE, gross margin and P/E ratio. Second, it creates a new version of that same skill, which maintains the history and enables rollback.